**WebFetch domain safety check failed (Claude Code)**

The WebFetch domain safety check is the step in which Claude Code's WebFetch tool sends a URL's hostname to `api.anthropic.com` to compare it with Anthropic's domain safety blocklist. If the check can't complete, WebFetch has no confirmation that the domain is safe, and it doesn't fetch the page. The tool result then holds one of two messages in place of the page: one saying the safety check is `rate-limited`, or one such as `Unable to verify if domain example.com is safe to fetch`.